**Got `stop_reason` `max_tokens` mid-loop. Save the response or drop it?**

Drop it. An async tool loop on the Claude Messages API, which runs slow tools in the background, proceeds only on two stop reasons: `tool_use` and `end_turn`. For any other value, `max_tokens` included, the loop ends and that response stays out of `messages`.

Place the check before the code that stores the response. In Python, inside the loop function, with `response` returned by `client.messages.create`:

```python
if response.stop_reason not in ("tool_use", "end_turn"):
    print(f"Claude stopped early: {response.stop_reason}")
    return
```

If the printed reason is `max_tokens`, raise the `max_tokens` value in the request.